**Q: I'm new to Managed Agents on Amazon Bedrock and setting one up with Terraform. How do I choose whether the agent's memory tool calls go through automatically or wait for confirmation?**

Use `tools.memory_toolset_20261030.default_config.permission_policy` on the `anthropic_beta_bedrock_agent` resource of the Anthropic Terraform provider. It is the default permission policy for the memory tools, and it controls whether tool calls are auto-approved or require confirmation. Three optional nested attributes are available: `always_allow`, `always_ask` and `auto`. None of them has fields of its own, so each is written as an empty object:

```terraform
tools = [{
  memory_toolset_20261030 = {
    default_config = { permission_policy = { always_ask = {} } }
  }
}]
```

The toolset's default policy is `always_allow`. A single memory tool, such as `memory_delete`, can override the default through its own `permission_policy` in the toolset's `configs` list.